An office manager arranging a weekend away for his parents wants opening times and reviews that are true this month, and he has been checking every venue by hand in separate browser tabs. Web search in Claude covers this work. It lets Claude find current travel information, reviews and operating hours, so it should be enabled before he asks Claude to research and build the itinerary.

If he looks for the setting and finds none, nothing is broken. The new Claude experience has no web search toggle, and Claude searches the web when it helps. In either case he describes the destination, the length of the stay and what his parents enjoy, and he asks Claude to search the web for current recommendations.